**Q: What do `last_error` messages look like on an Anthropic telemetry destination? Mine says `invalid address` and I'm not sure what that covers.**

`last_error`, found under `delivery_health.traces` in the `anthropic_telemetry_destination` data source of Anthropic's Terraform provider, describes the most recent failed delivery. Examples are `temporary DNS failure`, `TLS failure`, `timeout`, `connection failure`, `invalid address`, `HTTP error (status 503)` and `redirect (status 301)`. The message `invalid address` is used in two cases: a hostname that doesn't exist, and an address that isn't publicly routable. The message is the same for both, so check your endpoint for each. Anthropic's OpenTelemetry export guide gives the likely cause of each error.